# Worked Example: One Upstream Call from an MCP Tool

The mcp-builder skill's Node/TypeScript guide for v2 of the MCP TypeScript SDK routes all upstream API traffic through a module-scope helper called `apiRequest`, which every tool uses. It relies on the `fetch` built into Node 20+. This is the core of the helper in the guide's complete example:

```typescript
const response = await fetch(url, {
  headers: { Authorization: `Bearer ${API_KEY}`, Accept: "application/json" },
  // Aborts when the client cancels the call, or after 30 seconds
  signal: AbortSignal.any([signal, AbortSignal.timeout(30_000)])
});
if (!response.ok) throw new ApiError(response.status);
```

The `headers` line is where the API's requirements go. Here it carries the API key; a `User-Agent` or version header would be added at the same spot.

In the `signal` line, two abort conditions are combined. The `signal` variable is the `ctx.mcpReq.signal` that the tool handler passed in, so cancelling the tool call cancels the upstream request too. The second condition ends the request after 30 seconds.

The last line handles a failed response. Suppose the API rejects the call because of a rate limit. `ApiError` gets its message from `httpErrorMessage`, the example's function that maps HTTP statuses and timeouts to text explaining how to recover, such as "Rate limit exceeded. Wait a minute before making more requests." The error also retains the HTTP status, which lets a caller handle a 404 differently from a 401 or a 429.

The tool handler need not catch this error. Whatever a tool handler throws, the SDK converts into a result marked `isError: true`, and the result's text is the error's `message`. The recovery advice therefore becomes the tool's result.